An evaluator who needs the exact, scoreable condition for passing a criterion reads the `What pass requires` column, and one who wants the rationale or design notes reads `Notes`. A criterion is identified uniquely by `ID` (for instance `R3` or `P1`) and named briefly in `Criterion`. With `Bucket`, the top-level category, and `Conditional`, which limits when a criterion applies, these are the six fields of every rubric CSV in the anthropics/k12-teacher-skills evals.